Call Handling Admin Automation is the seventh Zoom Phone scenario in the partner-built Zoom plugin for Claude, in Anthropic's `knowledge-work-plugins` repository. It uses the Zoom Phone call handling APIs to standardize three kinds of routing: business, closed and holiday. The standardized routing applies to three kinds of targets, namely users, auto receptionists and call queues.